Planning a trip and planning a dinner are the two example tasks Anthropic offers for people who link their personal apps to Claude. The idea is that Claude helps with the plan using apps the person already relies on. This suggestion appears in the Claude changelog entry titled "Fifteen everyday apps now connect to Claude," which introduces connectors for apps used outside work.